Where can a document that Claude should cite be placed when it comes from a tool call that the client handles? Since September 3, 2025, one answer on the Claude Platform has been the tool result itself. A client-side tool that pulls up an equipment manual, for example, can return it there in citable form. Anthropic's name for what it launched that day was support for citable documents in client-side tool results.